A 5xx, a 429 or a dropped network connection is a temporary kind of failure, and Claude Managed Agents (beta) labels it that way when you diagnose a stored OAuth credential. Running `mcp_oauth_validate` on an `mcp_oauth` credential in a vault, the per-user credential collection, groups those three errors under `status: "unknown"`, which tells your code to wait before trying again. If the token turns out to be working, there is nothing to fix, and the same field reads `"valid"`.